**Will my users get an approval prompt for the Microsoft Foundry settings in Claude Desktop on 3P? I thought anything an admin pushes just applies.**

That depends on how the setting arrives. Four Foundry keys require consent: `inferenceFoundryResource`, `inferenceFoundryBaseUrl`, `inferenceFoundryTenantId` and `inferenceFoundryClientId`. When a bootstrap server (a server that delivers configuration to the app) supplies one of these values, it applies only after the user approves it. The exception is when machine-scoped device management set that server's address. The `trustBootstrapDelivery` key overrides this default.

No approval is needed for a value that you set in an MDM profile, the local configuration file or the Enterprise Admin Console.